**What exactly counts as "one turn" for the advisor's call limit? I always thought of a turn as one API call.**

A turn can be longer than that. For `max_uses`, the advisor tool parameter (beta) that caps how often the executor model consults the advisor model, several Messages API requests may share a turn. A request continues the current turn in two cases: it resumes after `pause_turn`, or its last message holds nothing except `tool_result` blocks.

Suppose `max_uses` is 4 and the first request made three advisor calls. A follow-up whose last message has only `tool_result` blocks has one call left.

Resuming with a resumption token (Resumable Messages, beta) works differently. There the cap applies per request, not to the whole turn.